The TypeScript reference custom tool loop for Claude Managed Agents accepts the first processed `user.tool_confirmation` from any sender, so a script holding an API key, a Claude API access token or a self-hosted worker's cloud credentials could approve itself. If you can't keep those away from the script, add a record of your own. Store your user's answer before sending it, and run a call whose `evaluated_permission` is `ask` only if the stored answer allows it.